Server-side refusal fallbacks, the beta Claude API feature that re-runs a declined request on another model through the `fallbacks` parameter, bill each part of the call separately. A decline that happens mid-stream is charged at normal rates. The rescue, meaning the re-run on the fallback model, is charged at that fallback model's own rates, and cache repricing is applied automatically.